**Path-specific disclosures at Gate 3 of rfq-to-quote**

Gate 3 in the Claude for Manufacturing `rfq-to-quote` skill adds disclosures that depend on the path a line took. Path B, which adapts a different prior part's model, shows that model and its version, each parameter *from → to* with its drawing view and zone, and that the prior model's version did not move; if the line fell back to C2 (built from the drawing), the fallback and its reason are shown. Path A, text only, shows that every dimension is `from_text` and that the line is a ROM (rough order of magnitude) only. Path C1 shows that STEP import is unverified and treats every feature as a reading to confirm.